**Who actually runs Claude Platform on AWS? And when Anthropic ships something new, how long do I wait for it there?**

Anthropic operates it, and it has same-day parity with the first-party Claude API. Despite the AWS in its name, it is a separate platform from Amazon Bedrock. Bedrock belongs with Google Cloud Vertex AI and Microsoft Foundry in the group of third-party platforms, where feature support has to be looked up for each one.

The gap is visible in real features. Web fetch, web search and the `inference_geo` data residency parameter are all GA on the Claude API and on Claude Platform on AWS, while Amazon Bedrock supports none of the three.